**Q: My hook returns `allow`, and hooks run before everything else in the Claude Agent SDK, so that's the final word on the tool call, right?**

It isn't. Hooks are the first step of permission evaluation in the Claude Agent SDK, and a hook can deny a tool call outright or pass it on. An `allow` result doesn't skip the next two steps, though. Claude Code evaluates deny rules and ask rules regardless of what the hook returned.

A matching deny rule still blocks the call, and an applicable ask rule still sends it to your `canUseTool` callback, the function that handles calls needing approval. If your hook returns `allow` for a command that `disallowed_tools=["Bash(rm *)"]` matches in Python, the command is denied anyway.